A research team lead notices that his analysts spend most of a project locating numbers and double-checking them, hopping between a data portal, a spreadsheet and a document. He is gathering vendor claims about tools that might shorten that.

The marketplace listing for the Euromonitor Passport connector for Claude makes claims on exactly these points. It says the connector will "cut the time spent finding and validating data" and help users "move from question to decision faster." It also says that "research, analysis, and drafting all happen in one place," so users stay in their workflow. The features described alongside these claims are natural-language questions answered from Passport data and citations that lead back to Passport. These are the listing's own statements, and it gives no measured time savings with them.